**Q: My understanding is that the S&P Global Plugin's Earnings Previews skill looks ahead to a report that hasn't come out yet and includes consensus estimates. Correct?**

Correct. Earnings Previews generates a structured preview of an upcoming earnings report. Along with consensus estimates, the preview includes recent guidance, analyst sentiment and key things to watch, and all of it is sourced from S&P Capital IQ. The plugin's README, in the anthropics/financial-services repository, lists an S&P Global LLM-ready API subscription as the requirement for this skill. Its example prompt is "Give me an earnings preview for Salesforce."